TLS in a Claude Platform MCP tunnel (research preview) is carried within the WebSocket stream that reaches your proxy, while the listener on port 8080 is itself plaintext WebSocket. Checking the tunnel is therefore a job for the Messages API or a Managed Agent. Anyone who tries a direct HTTPS call with `curl https://<proxy>:8080` gets an expected failure, reported as `wrong version number`.